**Deferring heavy content in an MCP App's tool results**

Deferring heavy content is a way to design tool results for an MCP App, an app that renders with a Model Context Protocol (MCP) tool call. The initial result carries only identifiers or previews, and a separate tool retrieves the full content when it is needed. It suits large blobs such as full document text, base64-encoded images or extensive logs. The aim is to remain below approximately 150,000 characters, the point at which claude.ai and Claude Desktop, with the code execution sandbox active, store the result as a file and the app never hydrates.